# Walkthrough: a monthly review of logged tool calls in Inference hooks

A team running an Inference hooks AI security server (Claude Enterprise only) tests its tool call rules against real traffic by logging every `tool_name` and `tool_info` it receives and reviewing them regularly. This team chose a monthly review. Below are four illustrative `tool_info` values from the log, with the reviewer's reasoning.

```json
{"type": "platform", "tool_type": "web_search_20250305"}
```

The Claude API ran this tool while serving the request. Every platform tool has `tool_type`, the versioned type of a tool that Anthropic defines, and some client tools have it too. The reviewer confirms that the rule compares the whole string and doesn't split off `web_search` or the digits.

```json
{"type": "application"}
```

Anthropic runs this one as well, as part of the application that made the request. A rule written only for `"platform"` doesn't cover it.

```json
{"type": "client"}
```

This is the category for tools that fit none of the other values, usually ones run by the application calling Claude. It was logged with a `tool_name` that no rule mentions. Unfamiliar names are expected, so the reviewer checks that the server's chosen verdict for unmatched calls was applied.

```json
{"type": "third_party", "toolset_name": "crm"}
```

The tool here was `crm_search`, on an MCP server. `toolset_name` labels the server or group a tool belongs to and isn't a stable identifier. The reviewer finds a deny rule that requires both this value and the tool name. Such a rule lets the call through if either one changes or is missing, so it is rewritten to deny when any single value matches.